Aiyana's team runs two different Rust chatbots against the same tool server. Looking at how each one introduces itself on connection, she finds that both give the name of the library they are built on, so she cannot tell them apart.

With `rmcp`, the Rust SDK for the Model Context Protocol (MCP), a client that supplies no `ClientConfig` reports rmcp's own crate name and version instead of its own. The fix is to build a config containing an `Implementation` with a name and version, as the Rust MCP client tutorial does with `rmcp` 3.4:

```rust
let config = ClientConfig::new(
    ClientCapabilities::default(),
    Implementation::new("mcp-client-rust", "1.0.0"),
);
```

All three types are imported from `rmcp::model`. The tutorial then opens the session by calling `serve_with_lifecycle` on this config. Aiyana gives each chatbot its own two strings in place of `"mcp-client-rust"` and `"1.0.0"`.